Aiko's Model Context Protocol (MCP) server crawls a museum's image folders without knowing in advance how many files exist. Unable to compute a percentage, she sends the number zero in every status update until the crawl finishes.

In MCP specification 2026-07-28, the `notifications/progress` notification handles this case. Its `progress` field is the progress made so far, and it should go up each time progress is made, even when the total is unknown. Aiko can report a running count of files. The optional `total` states how many items there are to process, or the total progress required, and she includes it only if it is known. The optional `message` describes what is currently happening.

```json
{
  "progressToken": "oivaizmir",
  "progress": 50,
  "message": "Scanning image folders"
}
```

Should the file count become known, she can add `"total": 100` or whatever the real figure is.